A ski resort's conditions bot polls thirty lift-status feeds and stuffs every reply into the conversation. Its developer wants Claude to loop over the feeds in code and report only closures, but procurement has not yet settled where the resort will buy access to Claude.

Programmatic tool calling handles the loop: Claude writes a script that calls the feed tool inside a code execution container and returns a filtered result. Procurement can choose among four platforms, each offering the feature through the Messages API:

- Claude API
- Claude Platform on AWS
- Claude Models on Google Cloud (Anthropic managed)
- Microsoft Foundry (hosted on Anthropic)

On any of them, the developer picks a model listed for the feature on that platform and includes the code execution tool, version `code_execution_20260120` or later. Managed Agents does not offer it.